**Briefing for plant IT: what `custom-connector` asks for and hands over**

The Claude for Manufacturing plugin uses its `custom-connector` skill when a plant system has no MCP server from its vendor. Several of the skill's rules affect IT staff and system administrators directly.

*Credentials.* The skill never accepts a credential in conversation. Credentials come from customer IT through a secure path, and they never go in a skill file, a prompt, or the chat.

*Questions about the system.* Where the name of a system is ambiguous, Claude is told to ask that system's administrator for the product, version and hosting. Guessing these from a login URL is forbidden. An administrator's answer helps narrow the search for a way in, but version and hosting alone are no proof that a given access method works.

*Deliverables.* The skill needs no connector of its own to run. What it hands over depends on the access tier that the target system supports, and is one of five things: setup instructions, a wrapper, a view definition, a Zap specification, or an export specification.

*Hosting.* The skill draws its boundary in two sentences: "A Claude skill produces artifacts. It does not stand up and host infrastructure." It says it is not a deployment tool and that scoping it as one is the most common way to get it wrong.

*Effect on the rest of the plugin.* Whatever system is reached gets mapped onto the consolidated dataset schema, which comes from the `data-consolidate` skill. The mapping target is `shared/contracts/consolidated-dataset.md`. Because new data arrives in that shape, no downstream skill has to change.